A backend developer is wrapping several Claude API calls in one internal HTTP client. He now has to add the call that shows which storage buckets are registered to his organization, and he needs to decide which headers that request should carry.

The call is List External Storage, `GET /v1/organizations/external_storage`, and it belongs to the beta part of the Claude API. Its documented example requests send two headers: `anthropic-beta: efs-2026-10-01`, the beta header, and `anthropic-version: 2026-10-21`, the version header. Both appear in the example for `api.anthropic.com` and in the example for Claude Platform on AWS.

```bash
curl https://api.anthropic.com/v1/organizations/external_storage \
    -H 'anthropic-version: 2026-10-21' \
    -H 'anthropic-beta: efs-2026-10-01' \
    -H "Authorization: Bearer $ANTHROPIC_API_KEY"
```

Setting those two values in his client makes his request match the examples.